**When a site asks whether the user is human**

A human-verification check that appears during a task is a point where the site needs the user. In Claude Desktop on third-party (3P), starting with version 20.3155.0, Claude can tell the user which site raised the check and offer two options. A user who wants to finish the check selects **Go to the page**, while a user who wants Claude to leave it untouched selects **Dismiss**. The element that carries the site's name and these options is the CAPTCHA card.